**Q: I manage a platform team and our allow-lists are a chore. What did auto mode in Claude Code change for Garner Health?**

Evan Magnussen, Garner Health's platform engineering manager, had the same chore. In Anthropic's August 7, 2026 article, he described permission management before auto mode as a tedious cycle of hand-curating approved command lists and watching piped commands get rejected. Auto mode has a classifier evaluate each action instead of asking for approval of every command. Magnussen and most of his colleagues use it in every session, from researching the codebase to managing external integrations through MCP. He said: "We've built out a standardized software development lifecycle for the entire engineering organization that is really only possible because of auto mode."